Luis, a Python developer new to TypeScript, keeps stalling on everyday constructs: dictionaries, missing values, two kinds of number. The run1-toml Translation Rulebook in anthropics/code-migration-kit-with-claude-code fixed canonical mappings for these when porting toml 0.10.2.

- A `dict` becomes `Record<string, TomlValue>` as a plain object. JS preserves insertion order, so the OrderedDict variant in `ordered.py` turns into a no-op shim, which is still ported 1:1 with a comment.
- `None` in data becomes `null`, never `undefined`.
- An optional parameter written `=None` becomes `param?: T` in the signature.
- Both `int` and `float` become `number`. TOML ints beyond `Number.MAX_SAFE_INTEGER` are still translated as `number` but get a `TODO(port)` marker, which flags a deferred decision.
- Chains of `isinstance(x, T)` become `typeof` or `instanceof` narrowing in the same order.